**Q: I like the idea of an agent reviewing flagged payments, but I don't want it having the last word on the scary ones. How does the Claude Cookbook example pass those to a person?**

Through a custom tool named `escalate`. In the fraud review agent built on Claude Managed Agents and MongoDB Atlas, it sends a risky case to a human reviewer, who makes the final decision. Its description aims it at medium-confidence, high-value, structuring (such as deposits kept just under a reporting threshold) or fraud-ring cases. The agent must supply `transaction_id`, `recommended_decision` (`approve` or `reject`) and `reason`, and may add a numeric `confidence`. While waiting, the session sits idle server-side via `requires_action` until you respond.